Changing which `prompt` or `model` a workflow agent uses was out of reach for Claude Code mods before version 2.1.300, because the relevant hook could only refuse such an agent. Anthropic's 2.1.300 release added support for rewriting both values on a workflow agent. A mod makes that rewrite in the `agent.spawn` hook.